**How can a grader verify quotes?**

Is confirming that the quoted string is on the page enough? I'm writing a rubric for Claude Managed Agents Outcomes.

A string match is only half of it. In the Claude Cookbook example for Outcomes, a Managed Agents beta feature, the rubric has the grader agent test every quote in two ways after fetching the cited page.

The verbatim check marks QUOTE_MATCH if the exact string appears on the page and NOT_FOUND otherwise. Curly and straight quotation marks are treated as equivalent.

The support check marks SUPPORTS_CLAIM if the passage actually backs the claim it is cited on in the brief. It marks UNSUPPORTED if the passage is tangential, contradicts the claim, or is just a general statement of fact. A quote can be copied exactly and still fail this second check.